When a holiday plan shifts mid-search, such as new dates, a different destination, a tighter budget or an extra amenity, the traveler can adjust the request in the same conversation with Claude. The Novasol plugin supports this kind of refinement, and its listing in the Claude marketplace states that the matching homes update instantly.